**Order of work for a Claude SSO rollout**

A successful transition is more likely when an organization takes time to test, communicate and plan before it enables domain verification and single sign-on (SSO). Some organizations have structural work to finish as well. A Claude Console organization that should share the SSO configuration of a Team or Enterprise plan, for instance, may first need to be merged into that plan's parent organization, which holds the SSO settings. With such prerequisites complete, the Claude or Console organization proceeds to SSO setup.